"$5 / MTok" means nothing yet to a developer at a veterinary clinic who is budgeting an appointment-reminder bot. She first guesses that it is a price per thousand words.

MTok stands for million tokens, and Anthropic prices Claude models in USD, so $5 / MTok is $5 for every million tokens. At that rate, 200,000 tokens cost $1.

Her budget needs five rates, because every Claude model has five:

- **Base input tokens.**
- **5-minute cache writes:** writing a prompt prefix (the opening part of a prompt) to the 5-minute prompt cache.
- **1-hour cache writes:** writing a prompt prefix to the 1-hour prompt cache.
- **Cache hits and refreshes:** reading a prefix from the prompt cache, which also refreshes it.
- **Output tokens.**

On Claude Opus 5, for instance, those rates are $5, $6.25, $10, $0.50 and $25 / MTok, in that order.